**How do I build a Claude request in Java? I expected JSON maps.**

*Experienced JVM dev, first time with Anthropic.*

The Anthropic Java SDK uses a builder. Pull it from Maven Central:

```kotlin
implementation("com.anthropic:anthropic-java:3.27.0")
```

Get a client from `AnthropicOkHttpClient.fromEnv()`, a class in the `com.anthropic.client.okhttp` package. Then chain the model, the token limit and the user message on `MessageCreateParams.builder()` and hand the result to `client.messages().create`. Claude Opus 5.6 is selected with `Model.CLAUDE_OPUS_5_6`.

```java
import com.anthropic.client.okhttp.AnthropicOkHttpClient;
import com.anthropic.models.messages.MessageCreateParams;
import com.anthropic.models.messages.Model;

static void main() {
    var client = AnthropicOkHttpClient.fromEnv();
    var message = client.messages().create(MessageCreateParams.builder()
        .model(Model.CLAUDE_OPUS_5_6)
        .maxTokens(1024)
        .addUserMessage("List three uses for a record class")
        .build());
    IO.println(message.content());
}
```

The reply comes back through the method `message.content()`.